**An upgraded SDK, yet the key is in `X-Api-Key`**

Finding the API key in `X-Api-Key` on a request from an Anthropic SDK release for Claude API version `2026-10-21` is expected for one platform: Foundry, which the switch to `Authorization: Bearer` leaves out. Python's `AnthropicFoundry`, PHP's `Anthropic\Foundry\Client`, and Ruby's `Anthropic::FoundryClient` behave this way. So do `apiKey` in TypeScript's `@anthropic-ai/foundry-sdk`, C#'s `AnthropicFoundryApiKeyCredentials`, the Java `FoundryBackend` builder's `apiKey`, and, in Go, the `APIKey` field of `foundry.ClientConfig` or the `ANTHROPIC_FOUNDRY_API_KEY` environment variable.